# Matching a JWT's audience and subject in Anthropic federation rules

A federation rule, as the `anthropic_federation_rules` data source of the Anthropic Terraform provider (public beta) reports it, accepts tokens from one issuer. The item's `issuer_id` holds that issuer's tagged ID, and `issuer_name` holds its display name at the time of reading. The rule itself has a tagged `id`, an admin-chosen slug in `name`, and possibly a free-text `description`.

Coming from the right issuer is not enough for a rule to apply. The `match` attribute lists the conditions that the verified JWT (JSON Web Token) must satisfy. It has four fields, `audience`, `claims`, `condition` and `subject_prefix`, and every one that is populated must pass. Two of them each test a single named claim, a claim being a named value inside the token.

The first is `audience`, which is compared exactly with the `aud` claim. If `aud` is an array, a match on any element counts. Omitting `audience` does not remove the check: the JWT's `aud` must then equal Anthropic's expected audience for the issuer. Setting the field overrides that default.

The second is `subject_prefix`, which is compared with the `sub` claim. Despite its name, the comparison is exact unless the value ends with `*`, and only then does it become a prefix match. The provider's documentation gives this placeholder value:

```
repo:my-org/my-repo:ref:refs/heads/main
```

Because that string has no trailing `*`, a rule that holds it matches only a `sub` equal to the whole string. When a rule populates both `audience` and `subject_prefix`, a token that passes one test and fails the other does not satisfy the rule.